**Sorting leftovers from a model that refused mid-stream**

Imagine a Claude API stream that delivers thinking, a server tool call with its result and a client tool call before another model takes over. For the next turn, the `server_tool_use` block and its result stay; had no result arrived, the block would go. The `tool_use` block is removed and gets no `tool_result`. The `thinking` is removed, as any `redacted_thinking` or `connector_text` would be. In server-side fallback (beta), these rules cover whatever precedes the last `fallback` block.